Consider a Claude app that sends an outbound email and writes to a database on every request. Running it N times in a row for an eval would repeat those effects. The claude-api skill's build-eval workflow asks for the invocation nearest to production that is still safe to repeat. Calling the real entry point directly is one option, and using the real prod endpoint with test or mock user IDs is another, isolated and easy to clean up. A third mocks just the DB writes, emails and external side effects while keeping everything else real: the thin test-mode wrapper.